Whether a requested scope takes effect depends on where the service looks for it. With an `oauth2_jwt_bearer` credential, Claude Tag writes it only into the signed JSON Web Token (JWT). Should the service not read that claim, the access token may grant either more or less than you requested. The optional `scope` field sets the claim in the Claude Tag API, a beta available only to Claude Enterprise organizations, and the optional `subject` field sets the JWT's `sub` claim.